More bugs caught and fewer false positives was the quality claim made by a founder of a code review platform built on Claude. Customers of the platform are told to run a two-week free trial and compare it against competitors, and the founder called their choice to buy it over other tools "the real data". The speaker, quoted in an Anthropic case study, was Allis Yao of cubic.